Two requests land on the platform team at an exam-prep publisher. The content group wants its weekly bulk run of practice questions, submitted through the Batch API, to finish sooner. The tutoring group, whose traffic runs under a Priority Tier commitment, wants answers to stream more quickly. Both propose the same switch.

That switch is fast mode, which delivers up to 2.5x higher output tokens per second at premium pricing when a request sets `speed: "fast"`. It fits neither setup as it stands, because fast mode is not available with the Batch API and is not available with a Priority Tier commitment.

Work that needs the higher output rate has to go outside those two options, for example as Messages API requests to a supported model such as Claude Opus 5.5. Fast mode is also compatible with streaming, where the gain in output speed is most visible.